**Is there a separate preview option for multiagent sessions?**

Developers moving from a single agent to a multiagent Claude Managed Agents (beta) session have no new opt-in to learn for incremental previews. Such a session has several threads, and each thread publishes events on a stream of its own. Requesting previews there uses the two values already valid at session level, `agent.thinking` and `agent.message`. They go in the same query parameter on the thread's stream request, named `event_deltas[]`.